A GitHub Actions job or a Kubernetes workload can call the Claude API under an identity of its own, one that belongs to no person. That named, non-human identity in the organization is a service account, and the authentication method that lets code act as one is Workload Identity Federation. It fits CI, servers and clusters that have an identity provider to vouch for the workload with a signed token, and it is limited to a single workspace.